**Handing a piece of work to a separate Claude request**

A main agent sometimes needs a self-contained question answered, such as whether a police report was filed on a claim. On the Claude Messages API, the application can start a new request, fill its separate `messages` array with just the material that question needs, and pass the result to the main agent. Anything left out of the new request is not visible to it. A request used this way is what the term subagent means on the Messages API.